Requests from an outdated copy of Claude Desktop are rejected by Anthropic's servers when the member's Claude Enterprise organization has the HIPAA configuration, and the member sees an **Update required** dialog. A version that is accepted now may be rejected later, since Anthropic moves the minimum upward over time. The version that the HIPAA configuration requires is Claude Desktop v2.19675.0 or any later release.